A finance director reviewing a finished AI project asks what the company gained besides one working agent.

Anthropic's forward deployed engineering (FDE) team argues that a repeatable process is as valuable an output as the agent. In its account, the production agent is just one output of the build, and it lists seven others:

- Use case prioritization checkpoints
- MCP servers
- An agent runtime
- An eval suite, the tests that score the agent
- An acceptance criteria framework
- Runbooks
- A team that has been through the loop once and has a deeper understanding of the agent build methodology

The loop is the FDE team's playbook of five phases and 13 steps, which a use case moves through from idea to production. The director can use the list as an inventory of what the project left behind.